A Code session in Claude Desktop on third-party (3P) lacks Claude's design and deck tools when it runs over SSH, runs in WSL or starts through a launcher, and every Code session lacks them when the app is older than 20.3155.0. From that version on, a session running on the user's own computer can show a design or slide deck next to it, started by typing `/design` or `/slides`.